**We have about thirty helper agents. Can one lead agent in Claude Managed Agents list them all as subagents?**

Not in one list: `predefined_agents` holds at most 20 entries. It's an optional roster on enabled `subagents` and on enabled `workflows` within the `multiagent_20261001` setting. An entry can be an ID string, a `{type: "agent", id, version?}` object where `version` is optional, or `{type: "self"}`. This CreateAgent fragment uses all three:

```json
"multiagent": {
  "type": "multiagent_20261001",
  "subagents": {
    "type": "enabled",
    "predefined_agents": [
      "agent_abc123",
      { "type": "agent", "id": "agent_def456", "version": 4 },
      { "type": "self" }
    ]
  },
  "workflows": { "type": "enabled" }
}
```

Pick the 20 or fewer that this agent needs. Requests use the Managed Agents beta header, `managed-agents-2026-04-01`.